`Authentication failed` is the only message that a denied Workload Identity Federation (WIF) exchange gives. It arrives in an opaque `401` `authentication_error`, and the text is identical no matter which check rejected the identity token, so a GitHub Actions log can't reveal the cause from the response alone. The deny reason is, in most cases, shown on the attempt's entry in the Claude Console's authentication history page at `platform.claude.com/keys/workload-identity?tab=history`.